An Admin API key cannot be used to add a service account to a workspace through `POST /v1/organizations/service_accounts/{service_account_id}/workspaces` in the Claude API. The credential that works is an OAuth access token scoped to `org:admin`. Running `ant auth login --scope org:admin` produces one, and a workload identity federation rule is the other way to obtain it. This requirement belongs to the endpoint called Add Workspace To Service Account.